A developer on a PHP marketplace for second-hand furniture is preparing base64-encoded photos for Claude. She needs to create the typed object that holds the image data and sees two ways of doing it.

The Anthropic PHP SDK calls such objects value objects, and `Base64ImageSource` is one of them. The recommended way to initialize one is the static `with` constructor, passing named parameters. In the snippet below, `...` stands for the remaining named arguments:

```php
Base64ImageSource::with(data: 'U3RhaW5sZXNzIHJvY2tz', ...)
```

Builders are provided as well. In that style she creates the object first and then sets a value through a method such as `withData`:

```php
(new Base64ImageSource())->withData('U3RhaW5sZXNzIHJvY2tz')
```

Both forms are part of the SDK. For new marketplace code, the static `with` form is the one to start from, since it is the recommended approach and matches the named-parameter style of the SDK's method calls.